The first question in each session of a tabletop-miniatures painting coach costs more than it did before the developer began saving the long style guide for reuse. He suspects a billing bug.

The charge is expected. Writing a prompt prefix to Claude's prompt cache is priced above ordinary input, and the longer-lived cache is the more expensive one. Across Anthropic's model prices, a write to the 5-minute cache works out to 1.25x the base input price and a write to the 1-hour cache to 2x.

His coach runs on Claude Opus 5.6, which charges $4 for base input, $5 for 5-minute writes and $8 for 1-hour writes per million tokens. Storing a 100,000-token guide therefore costs $0.50 or $0.80, against $0.40 as plain input. Later reads on Claude Opus 5.6 cost $0.20 per million tokens, a rate that differs by model.